`compaction_unavailable` is an error code of the Claude Messages API (`POST /v1/messages`) that carries HTTP status 529 and appears in `error.details.error_code`. It means that the compaction could not be completed for a transient server reason, so the request should be retried. Other compaction codes, such as `compaction_signature_invalid` and `compaction_block_misplaced`, use HTTP 400 and describe problems with the `compaction` block in the request.